**I always assumed caching was pointless for LLM chat backends, so I left it out of my Claude support service. Was that a mistake?**

It is worth revisiting. Implementing caching in the HTTP service for a Claude support chatbot can help in two ways: it can improve response times, and it can reduce unnecessary API calls.

The HTTP service here is the API wrapper around your chatbot code, built with a framework such as Flask or FastAPI, which accepts user input and returns Claude's reply. Caching is one of the characteristics that this service could have. The others are Server-Sent Events (SSE), which stream responses from server to client in real time, and context retention, which keeps a conversation continuous when a user leaves and returns.

Leaving caching out means giving up a possible gain in speed and in API call volume.